**Notes on scripting the grant setup: what a script can check and what needs a person**

Operators of self-hosted Claude Managed Agents repeat the server setup for workload authorization grants (beta) for every MCP server, which makes automation tempting. Grants let the server trade a signed JWT for a per-agent OAuth access token. Some steps reduce to log checks, and others depend on people.

**Needs people.** Setup opens outside your systems, with the owners of the authorization server and the MCP server preparing their servers to accept grants. Both owners must also confirm, before any host is allowed, that no port needed for grants has a service that trusts requests from your network. Anyone who can save an agent or start a session can send MCP requests to any path on allowed hosts and ports, and the `urls` setting does nothing to narrow that. Without both confirmations, the setup stops.

**Checkable before editing.** List agents through the API and find that call's `/v1/agents` `request` line in a server's `info`-level log:

- Status `200` and no `workspace` field: proceed.
- Line absent, or a different status: correct the call or the log level, then repeat.
- `workspace` field present: halt. The steps can open other hosts, and the `config.mcp.allowed_hostnames` rules in the documentation in your release's archive cover this case.

**Checkable in the environment.** Test whether `CMA_MCP__ALLOWED_HOSTNAMES` is set, not whether it has content. An empty value still overrides `mcp.allowed_hostnames` in the settings file, so the variable has to change along with the file.

**Checkable after restart.** Require three things in the log of each server, not just one of them: your `mcp.allowed_hostnames` list, `workload authorization grants are signed`, and `cma-server listening`.